A test for a greenhouse climate advisor rehearses an emergency rollback: a chat starts on Claude Fable 5.2, then continues on Claude Fable 5.1. The developer wrote the test to expect a failure and planned to trim the history in response. The failure never arrives.

That result is how the Claude API handles the switch. Claude Fable 5.1 can't read the thinking blocks, the stored reasoning, that Claude Fable 5.2 produces. The API drops those blocks itself, doesn't bill them, and lets the request succeed. The trimming code is unnecessary: keep sending the whole conversation when switching models and when switching back.

What the rollback does cost is the reasoning that Claude Fable 5.2 added, which is missing on turns that run on Claude Fable 5.1. The test can check for this by sending the `thinking-binding-controls-2026-08-01` beta header, which makes the response list each dropped block in `input_transformations`.